**Q: A coworker told me `/diff` in Claude Code can be swapped out now. True?**

Your coworker is correct. When Anthropic announced mods for Claude Code, it said the built-in `/diff` is now a mod, and that users can turn it off or replace it. Mods are small TypeScript functions that hook into things Claude Code does, including drawing part of the screen, and run before, after, or instead of them. With `/diff` implemented this way, you have two options beyond keeping it as it is: disable it, or put a replacement in its place.